**Q: I had Modal jobs going from the standalone Claude Science app. Now that the app has closed, they've stopped costing me money, right?**

No. Modal jobs started from the standalone Claude Science app keep running, and keep billing, after your app access ends. Access ended on December 16, 2026 (January 8, 2027 for Enterprise), and that cutoff doesn't halt them.

Their output is also at risk. Results from a Modal job can be lost unless Claude wrote them to a Modal Volume. That differs from jobs sent to a cluster or server over SSH, whose files you can copy from the job's folder under `.claude-science/jobs/` in the app's scratch directory once the job finishes.